**Q: Am I right that in the ip-legal plugin, the IP types I handle and my risk appetite are separate profile sections?**

Yes. `/ip-legal:customize`, the skill for adjusting a profile in the ip-legal plugin of Anthropic's claude-for-legal repository, lists them separately. The IP practice profile section sets which IP types are in scope, from patent, trademark, copyright, trade secret and design. It also holds the practice orientation: prosecution, transactions, enforcement or in-house portfolio. The Risk posture section takes one of three values, conservative, middle or aggressive, and covers what each one means for clearance thresholds, for freedom-to-operate (FTO) opinions, and for cease-and-desist escalation.